**Q: My MCP tool returns a list. A bare `z.array(...)` as the output schema should work with every client, shouldn't it?**

It won't work with all of them. Model Context Protocol (MCP) clients that use protocol version 2025-11-25 or earlier only accept an object at the top level of a tool's output schema, the schema that tells clients what shape of data to expect. The TypeScript weather server tutorial (TypeScript MCP SDK 2.0.0 or higher) deals with this in its `get_alerts` tool by putting the list inside an object under an `alerts` key. With the item fields shortened, it looks like this:

```typescript
import * as z from "zod/v4";

const alertsOutputSchema = z.object({
  alerts: z.array(
    z.object({
      event: z.string().describe("The kind of weather event"),
      severity: z.string().describe("How severe the event is"),
    }),
  ),
});
```

Wrapping your own list the same way gives those older clients the top-level object they require.